Tidying up a job-application helper, a developer turned off key-holding in the tool settings and then deleted the fallback branch of the dispatch code, reasoning that a switched-off action could never be requested.

That branch is still needed with the browser use tool (`browser_toolset_20260801`). Disabling a member, meaning one operation in the toolset, is done through `configs`:

```json
{
  "type": "browser_toolset_20260801",
  "configs": {
    "hold_key": { "enabled": false }
  }
}
```

The disabled member disappears from the definition Claude receives. Its removal is no guarantee that a call naming `hold_key` will never arrive. The executor, which is the application code that carries out browser calls, must therefore still handle a call to a disabled member, and the correct response is an error result. The helper's dispatch code should restore its fallback so that such a call gets an error result in reply.